**Claude told me in a Slack thread that "a permission check" blocked an action. What is doing the checking? I assumed it was just the model we picked for the channel.**

It's a separate checker. Claude Tag channel sessions and routines (scheduled tasks set up in channels) run in auto mode, where Claude's permission checker reviews each action and can stop it. That checker runs on Claude Sonnet 5, even when the sessions and routines themselves use a different model. The distinction matters on the Enterprise plan, where an admin can turn a model off for the whole organization: while Claude Sonnet 5 is off, the checker blocks actions it would otherwise allow.